A marketing lead at a bicycle parts company has one writer and a long backlog: a tutorial, two landing pages, older articles to refresh and copy to adapt for another market. Before adding any tool, he wants to know whether it spans that whole range or handles only blog posts.

Content Writer Skills - Automations.app, a plugin in the Claude marketplace, covers that spread. Its listing says that its 16 Agent Skills are for research briefs, article outlines, original blog drafts, tutorials, product and landing copy, case studies, evidence checks, substantive editing, SEO rewrites, repurposing, editorial calendars, accessibility, localization and content updates. Matching his backlog against the list, he finds tutorials, product and landing copy, content updates for the older articles, and localization for the new market all named.